**Whenever a Claude reply looks wrong, my Rust code bumps `max_tokens` and resends. Does that make sense for every early stop?**

It fits one case. In the Claude API Rust SDK, `message.stop_reason` equal to `Some(StopReason::MaxTokens)` means the reply was cut off, and a larger `max_tokens` is the remedy. That value is the third argument of `MessageCreateParams::new`.

A refusal is a different signal. When `message.stop_reason` is `Some(StopReason::Refusal)`, the field to inspect is `message.stop_details`:

```rust
use anthropic::types::messages::StopReason;

match message.stop_reason {
    Some(StopReason::MaxTokens) => eprintln!("Truncated; use a higher max_tokens"),
    Some(StopReason::Refusal) => eprintln!("Refusal details: {:?}", message.stop_details),
    _ => println!("{}", message.text()),
}
```

Split your retry logic along those two arms, so that the token increase applies to `MaxTokens` and refusals get their details logged.